**Q: One script to validate all my Claude Code slash commands at once?**

The command-development skill's testing-strategies reference, in the plugin-dev plugin, provides `test-commands.sh`. It sets `TEST_DIR` to `.claude/commands` and loops over every `.md` file there. Each file goes through two helper scripts: `validate-command.sh` checks structure and `validate-frontmatter.sh` checks the frontmatter. Every failed check increments `FAILED_TESTS`, as in the structure check:

```bash
  if ./validate-command.sh "$cmd_file"; then
    echo "  ✓ Structure valid"
  else
    echo "  ✗ Structure invalid"
    ((FAILED_TESTS++))
  fi
```

At the end it prints the number of failures and runs `exit $FAILED_TESTS`, so the exit code is the failure count.